**The gap that short server lists leave open**

Giving each saved agent only the MCP servers it needs, in its own definition, is how access is limited in Claude Managed Agents (beta). The method doesn't reach agents defined at runtime: they have no definition to trim, and they use the servers of the agent that the session runs. Allowing only listed agents takes the entry below in `subagents` and again in `workflows`, with at least one agent in each `predefined_agents` list:

```json
{ "inline_agents": { "type": "disabled" } }
```

The `inline_agents` setting is part of the `multiagent_20261001` type, unavailable on Amazon Bedrock.